**Q: I keep seeing a "Salesforce Development" plugin in the Claude marketplace. What does it actually do?**

Its marketplace listing describes Salesforce Development as the foundation plugin for building apps and agents on the Salesforce Platform. According to that listing, it covers six areas: metadata authoring, Apex, deploy/retrieve with safety gates, security review, reporting, and discovery of what is installed versus available in your org. You use it from Claude Code by opening a Salesforce DX project, where it assists through validated skills, the Salesforce CLI and Salesforce-hosted MCP servers. Typical requests range from generating a custom object to deploying changes to a sandbox and running the tests.